**How to Respond to the Claude Code GitHub Action Roadmap as a Contributor**

The file ROADMAP.md, titled "Claude Code GitHub Action Roadmap", sits in Anthropic's GitHub repository anthropics/claude-code-action. It was addressed to people trying the beta of the Claude Code GitHub Action and laid out the path to `v1.0`. It also explains how to take part.

1. **Read the list with its caveats.** The order of items does not necessarily reflect priority, and the plan was declared subject to change based on user feedback and development priorities.

2. **Find the planned feature of interest.** Three examples from the list:
   - *Better code review behavior* covered inline comments on specific lines, plus reviews of higher quality with more actionable feedback.
   - *Ability to disable commit signing* was an option to switch off GPG signing in environments that do not require it, so that Claude could make commits with normal `git` bash commands. The roadmap expected this would likely become the default behavior once added.
   - *Customizable base prompts* would hand users full control of Claude's initial context. Template variables like `$PR_COMMENTS` and `$PR_FILES` would keep key contextual data available even when the default prompt was replaced entirely.

3. **Open an issue.** The maintainers ask anyone interested in contributing to a planned feature to open an issue and discuss implementation details with them.

4. **Offer feedback or a new idea.** Feedback on the planned features is welcome, and the maintainers say they are also open to suggestions for new features that the roadmap does not list.